Three different messages can appear when another change overlaps a Slack channel setup request in the Claude Tag API, the beta for Claude Enterprise organizations. One says "the channel changed while this request ran". Another says "the settings changed while this request ran; read them again and retry". The third, in which "place" stands for a channel or workspace, is "the place was removed while this request ran; read it again and retry". Whichever text a channel setup error carries among these, its code is `slack_channel_set_up_settings_conflict` and its status is `409`.